The response letter has gone out, and an operations coordinator at a small ticketing startup is ready to close the email thread. She wonders whether anything else needs writing down, especially since her team has no special software for this.

Step 6 of the dsar-response skill in Anthropic's claude-for-legal privacy-legal plugin is logging, and the reason it gives is short: "DSARs get audited." A DSAR is a Data Subject Access Request. The record for each one covers six items:

- Date received
- Date identity verified
- Date responded
- What was produced or deleted
- Exemptions claimed and their basis
- Who handled it

When a team uses a DSAR tracking tool, the record is created there. Her team has none, so a log file works.